**Q: If a department buys Claude for Government for several sub-agencies, the department's admins end up managing every single user themselves, don't they?**

They don't have to. In Claude for Government, department-level administrators can allocate seats and prepaid usage to sub-agencies while allowing each sub-agency to manage its own users. The department decides how seats and prepaid usage are divided, and user management can stay with the sub-agency that received them. Anthropic describes this as administration that matches how departments are organized, and it included the capability in its July 7, 2026 announcement of Claude Code and Claude Cowork in Claude for Government Desktop.